**Our Claude Platform org has zero data retention and an IP allowlist. If we pay for a vendor's requests through linked billing, those settings carry over since it's our bill, right?**

They don't. In Anthropic's linked billing beta, a product built on the Claude API can charge your usage to your organization, but the linked requests still run in the product's organization. That means the product organization's rate limits, data retention, and encryption keys are the ones that apply. Your own arrangements as the customer, such as IP allowlists and zero data retention, don't apply to those requests. Paying for a request changes who is billed, and the request keeps running under the product's settings.